**Q: What does "service account" mean on Claude Platform? Is it a spare user login we share for automation?**

It isn't a person's login at all. A service account is a named identity in your organization that isn't a person.

It matters because the credential on each Claude API request tells the API who is calling. Code that authenticates through Workload Identity Federation, the method for CI and for servers or clusters with an identity provider, acts as a service account. Code that relies on CLI sign-in, where someone ran `ant auth login` on their own computer, acts as the person who signed in. A build job using federation therefore calls as the service account, while the same script run on your signed-in computer calls as you.